Telling light tasks from genuinely complex queries automatically was a problem that Sendbird's AI/ML team, which works on Delight.ai's customer support agents, had been trying to solve with a system of its own. According to engineer Clara Park, light work does not call for Opus on each turn, while hard queries require that level of reasoning. Speaking to Anthropic about recent Claude Platform releases that impressed her, she pointed to a capability that, in her words, "solves the exact problem we were going after": the advisor tool in Claude.